The Grasp connector for Claude supports deal research from end to end, according to its listing in the Claude marketplace. The listing names five kinds of work. A user can build target, buyer and transaction lists, and can refine them with structured research. The user can also analyse financials and ownership, query and export data tables, and pull company profiles or decision-maker contacts.